A nightly script at an online bookstore refreshes its recommendation agent's instructions. Sometimes a colleague has changed the agent earlier that day, and the update is refused. The script spots this by searching the error text for the word "version".

That string match is fragile. On Claude Managed Agents (beta) endpoints, a request that clashes with the current state of a resource returns HTTP 409 with `error.type` set to `conflict_error`. Updating an agent with a stale `version` is one example of such a clash.

The `message` in the error body is text that can change, so code must never rely on it to recognize a conflict. The dependable signal is the HTTP status, 409. The script should branch on that status, and it can then fetch the agent again with `client.beta.agents.retrieve` (Python or TypeScript) before deciding how to reapply its edit.